**Q: We don't need Zoom events the instant they happen, and nobody here wants to babysit a long-lived connection. I suspect webhooks would be easier than WebSockets. Am I off base?**

Your instinct matches the guidance in the Zoom plugin for Claude, a partner-built plugin in anthropics/knowledge-work-plugins. Its WebSockets preflight runbook ends with a "WebSockets vs Webhooks Guardrail" that says webhook delivery may be simpler to operate if your use case does not need persistent low-latency delivery.

The runbook's condition for choosing WebSockets is that you can own connection lifecycle monitoring and reconnect behavior. Elsewhere it spells out that work: reconnect with backoff, heartbeat/ping-pong handling, capped retries with alerts, and one active consumer per subscription stream in each environment.